**Q: Free cash flow formulas in the dcf-model skill: what do they look like?**

In the dcf-model skill from Anthropic's anthropics/financial-services repository, the line items draw their percentages from a consolidation column, where INDEX formulas pull the selected scenario's assumptions:

```
D&A:            =E29*$E$21
CapEx:          =E29*$E$22
Δ NWC:          =(E29-D29)*$E$23
Unlevered FCF:  =E57+E58-E60-E62
```

D&A and CapEx are revenue times their percentages in `$E$21` and `$E$22`. The change in net working capital is the change in revenue times the NWC percentage in `$E$23`. Unlevered free cash flow is NOPAT (E57) plus D&A (E58) minus CapEx (E60) minus Δ NWC (E62). Before writing any of these formulas, Claude is told to confirm the scenario block row locations and set up the consolidation columns.